`content_mode` set to `"metadata_only"` inside the `traces` argument selects metadata-only spans when the Anthropic Python SDK creates an OpenTelemetry destination for the Claude API. The example below pairs it with `{"type": "all"}` to cover every workspace and prints the new destination's ID. Run it with admin credentials. Once traces are delivered, the service you chose holds them outside Anthropic, under its own retention and access controls.

```python
client = anthropic.Anthropic()

destination = client.organization.telemetry_destinations.create(
    endpoint_url="https://gateway.example.com/otlp",
    headers={"authorization": "Bearer YOUR_OBSERVABILITY_API_KEY"},
    traces={"content_mode": "metadata_only"},
    workspaces={"type": "all"},
)

print(destination.id)
```